**Resume warning on Pro and Max plans in Claude Code**

The resume warning is a notice that Claude Code 2.1.304 added for users on Pro and Max plans. It appears when resuming an inactive conversation would use a noticeable share of the 5-hour usage limit. The user then has two choices: resume anyway, or start a new conversation. In the new conversation, Claude can look up the previous one if the user refers to it.